**Code review: sourcing answers in a RAG service (Python)**

The pull request asked Claude, through the prompt, to quote the retrieved passages it relied on. Review comments follow.

**Comment 1.** Replace the quoting instruction with the Claude API citations feature. The API parses citations into set formats and extracts the quoted text, `cited_text`, directly, so every citation is guaranteed to point validly into a document we provided. It may also lower cost, since `cited_text` is excluded from the output token count. In Anthropic's evaluations, the feature was significantly more likely to pick the most relevant quotes than prompting alone.

**Comment 2.** The product wants individual sentences highlighted, so send each retrieved chunk as its own plain text `document` block in the user message, next to the question:

```python
client = anthropic.Anthropic()

content = [
    {
        "type": "document",
        "source": {"type": "text", "media_type": "text/plain", "data": chunk},
        "citations": {"enabled": True},
    }
    for chunk in chunks
]
content.append({"type": "text", "text": question})

response = client.messages.create(
    model="claude-opus-5-6",
    max_tokens=1024,
    messages=[{"role": "user", "content": content}],
)
```

Here `chunks` is the list of retrieved strings and `question` is the user's query.

**Comment 3.** If we later want retrieved chunks left undivided, or want to control their subdivision ourselves, move them into custom content documents, whose content blocks the API does not chunk further.